# `inferenceGatewayHeaders` (deprecated)

`inferenceGatewayHeaders` is the older Claude Desktop configuration key for custom inference headers. Claude Desktop v1.40609.0 (2026-08-27) deprecated it and named `inferenceCustomHeaders` as its replacement. The old key was accepted until October 7, 2026, 12:00 PM Pacific Time. Past that cut-off, a configuration that depends on `inferenceGatewayHeaders` sends no custom inference headers. The replacement key takes its value as a JSON object:

```json
{"Name": "value"}
```